Disclosure decisions stay with the user: reaching out to upstream, filing a report, publishing externally and coordinated disclosure are all left to them. When an option combination appears exploitable in deployed software, Claude's part is to flag it at once and handle the details as sensitive. A run counts as done only if there was no network access. These rules come from the Configuration Interaction Audit, stage 3 of the attack-surface-analysis skill in the Claude Security plugin.